**We run Claude Managed Agents through Claude Platform on AWS. If our IAM policies restrict agent resources, is the whole agent area of the Claude Console covered?**

Most of it is. **Sessions**, **Environments**, **Credential vaults**, **Memory stores**, and **Webhooks** all read and write through the AWS gateway, which is where IAM actions for Claude Platform on AWS are enforced. The **Agents** page, where you view and manage agent definitions, uses the gateway too, with one exception. An agent's **Observability** tab, which shows that agent's session analytics, sends its requests straight to Anthropic and bypasses IAM action checks. Note also the separate **Agents overview** page, with session counts, error rates, and active time: it skips the gateway for everything except its list of agents.